Anthropic's Claude changelog entry of August 10, 2026 on Claude Sonnet 5 pricing applies to API accounts. It told developers that they could go on building with Claude Sonnet 5 at the price they were already paying, in the words "You can keep building on it at the price you have today." That price was $2 per million input tokens and $10 per million output tokens, the introductory pricing that the same entry declared to be the model's standard price.